How much changes for a print shop already on Claude Opus 5.5? Its agent on Amazon Bedrock clicks through layout software, another service asks for quicker replies at the counter, and brochure copy is queued in bulk.

Moving to Claude Opus 5.6 touches each of those workloads:

- On Amazon Bedrock, replace the `computer_20251124` computer use tool with the toolset.
- Check any requests that ask for fast mode.
- Limit each batch request to 128,000 output tokens.

Some steps that older models need do not apply here. Coming from Claude Opus 5.5, there is no thinking type to remove, no forced tool use to replace, and no step to set effort explicitly; thinking and tool choice settings carry over, and the prices are the same. Two things deserve a look first: the data retention requirement, and whether the shop's code edits earlier turns.